`domain_claim_deadline_updated` (the `DomainClaimDeadlineUpdated` object) is an activity type in the Claude Compliance API feed, listed by `GET /v1/compliance/activities`. It records that the migration deadline of a pending domain claim, a claim over personal accounts on verified domains, was moved. The new date can be later or earlier than the old one, and the move is made by Anthropic staff or an automated process.